A spreadsheet of rates copied from a forum thread has been guiding decisions at a bicycle repair marketplace. The backend developer there uses Claude to turn mechanics' shorthand notes into readable quotes for customers, and he no longer trusts figures that nobody can trace to an origin.

His requests go through Amazon Bedrock's `bedrock-runtime` endpoint, the one that offers the `InvokeModel` and `Converse` APIs with AWS event-stream encoding. For developers calling Claude this way, AWS keeps a pricing reference: the Amazon Bedrock pricing page, found at https://aws.amazon.com/bedrock/pricing/.

He can replace the forum numbers by opening that address and putting the link at the top of the spreadsheet, so teammates check AWS directly. For Anthropic's side of the same topic, "Cloud platform pricing" in Anthropic's documentation has the details.